Clicks, signups, and sales are the three results that one Claude marketplace plugin says it tracks. The same listing adds two other functions: building a social scheduling calendar and exporting a review-ready CSV, meaning a comma-separated values file. All three capabilities, the calendar, the CSV export, and the tracking, are claimed for the plugin named Social Media & Scheduling - Automations.app.